**Cleaning injected text out of a stored conversation**

Say injected text first showed up in message 3 of a ten-message conversation with Claude Sonnet 5.5. Cutting the text itself is only half of the job. All thinking blocks that follow its first appearance have to go too, through the end of the history. The same rule covers secrets and personal data on Claude models with preserved thinking. The cost is that Claude no longer has that reasoning to build on.